Anthropic's security and compliance integrations for Claude were introduced on May 21, 2026, as a set of 28 integrations between Claude and security and compliance tools. The announcement concerned two products, Claude Enterprise and the Claude Platform. Anthropic stated that the integrations let IT and security teams govern Claude across its platform and suite of products in the same way they govern other applications in their stack.